**The Bain & Company and Anthropic partnership in figures**

Several numbers appear in the August 25, 2026 announcement of the partnership between Bain & Company and Anthropic. Each counts something different.

| Figure | What it measures |
|---|---|
| 1,000 | Certified practitioners required for Global Premier, the top tier of the Claude Partner Network, which Bain joined |
| 19,000 | Bain employees, all of whom received Claude for client work and internal operations |
| More than 7,000 | Bain employees actively working with Claude within a few weeks of access, in the pilot phase alone |
| More than two-thirds | Share of pilot participants who adopted Claude for Excel |
| More than 1,500 | AI, data, analytics, architecture, and engineering experts in Bain's digital teams |
| 30% to 50% | Productivity gains that Bain helped clients achieve |

Some of these figures are easy to confuse. The 1,000 is the requirement for the Global Premier tier of Anthropic's partner program, while the more than 1,500 describes Bain's digital experts, who work alongside the firm's industry and capability practices. The 19,000 is the headcount covered by the rollout, and the more than 7,000 refers to active users early on.

The 30% to 50% range carries a condition. It came from multiple client engagements involving complex legacy codebases that lacked existing architectural context, so it describes client projects of that kind rather than Bain's internal work or every engagement.